**Choosing which plugin MCP servers sessions can reach**

Plugins in Claude Desktop on 3P (third-party) can bring their own remote MCP servers, and an administrator may want sessions to connect to only some of them. Two keys give that control over plugin-provided servers: `allowedPluginMcpServers` and `deniedPluginMcpServers`. An administrator sets one or the other to choose the servers. A server that these lists exclude is also closed to sign-in, so a user has no way to authenticate to it.